# `API_FORCE_IDLE_TIMEOUT` in Claude Code on Vertex and Foundry

`API_FORCE_IDLE_TIMEOUT` controls opting out of the idle timeout that Claude Code applies on Vertex and Foundry. Version 2.1.169 (June 8, 2026) restored a default idle timeout of 5 minutes on those two platforms, so that a stalled stream aborted instead of hanging indefinitely. Setting the variable to zero opts out:

```
API_FORCE_IDLE_TIMEOUT=0
```